**Q: Our frontend parses UI components out of the model's reply text, and each request carries a user id. How does the commerce-agents reference handle those two things?**

It changes both. For UI, the `anthropics/commerce-agents` reference uses a tool per component, filled on the server, with one `ui` event each. See `commerce_common/presentation.py`, and `enrichment.py` and `tools/presentation.py` for the role (shopping or merchant); the commerce-builder plugin's commerce-ui-tools skill covers it.

For sessions, the principal (the identity the session belongs to) is bound at session start and state is saved with the session, rather than carrying a user id in the request and rebuilding state per request. That code is `examples/demo_common/sessions.py`. Both rows appear in the `/review-commerce-agent` conversion table.